Of the two figures in a Usage and Cost Analytics API cost row, `list_amount` shows what the usage costs at list prices. Its partner, `amount`, shows the cost once discounts are applied but before any credits. In the beta reports by claude.ai project and project tag for Claude Enterprise organizations, `amount` is the one meant for charging departments. Be aware that it might not match the organization's invoice. Both values are decimal strings in cents.